When a session's thread list in Claude Managed Agents (beta) contains an entry whose `agent` is `{"type": "advisor", "model": ...}` and whose `parent_thread_id` points to the primary thread, that entry is an advisor thread. It was created for a consultation with the advisor, the model that gives the primary thread strategic guidance, and the `model` value is the one set in the agent's configuration. The 25-child-thread limit doesn't apply to threads of this kind.